**`npm install -g` as an in-place upgrade on shared storage**

`npm install -g` upgrades an npm installation of Claude Code in place, and it deletes the previous binary in the process. When several machines share the storage, the deleted file is the one that sessions on the other machines are still running, and a session crashes once its executable is unreadable. On shared storage, give each Claude Code version its own directory: install the new version beside the old ones and then move users over to it.